**`request_id`: position and use**

`request_id` sits at the top level of a Claude Managed Agents (beta) error body, beside `type` and `error` rather than inside the nested `error` object. A typical value is `req_011CRv1W3XQ8XpFikNYG7RnE`. Quoting this value in an issue report allows Anthropic to trace the request end-to-end.

```json
{
  "type": "error",
  "error": {
    "type": "invalid_request_error",
    "message": "Description of what went wrong"
  },
  "request_id": "req_011CRv1W3XQ8XpFikNYG7RnE"
}
```